**Sizing `budget` and alerting on it**

`budget`, written `Budget` in C# and Go, is the spending cap in Claude Managed Agents (beta), and Anthropic recommends one on every session and every deployment. Size it to what you expect a run to cost. The amount is expressed in cents, which makes "500" equal to $5. Pair the cap with a webhook alert that fires when a session reaches its budget.